**Troubleshooting AI in research work: four problems from AI Fluency for Scientists**

Each entry pairs a complaint with the explanation and remedy taught in AI Fluency for Scientists, a beta course on Claude Academy.

**The answers are generic.** The likely cause is missing context, since AIs tend to respond generically unless they know about your work. Tell the AI your research, your methods and your goals, and set that context up to persist between sessions. "Give AI the context and goals it needs" is the part of the course that covers this.

**Time is saved only while you sit at the keyboard.** That is how a chat works: every step waits on your direction. The alternative is to work agentically, handing over a whole workflow and establishing whether the result can be trusted. "Learn to work agentically" ends with a tested skill that does part of your work your way and an agent that reports on your field every week.

**You are unsure that two merged datasets line up.** Datasets may number positions differently, so check a known case. In the course's hemoglobin exercise, Claude maps UniProt variant notes onto a Protein Data Bank structure. The sickle cell variant sits at position 7 in the notes but position 6 in the structure, and the learner clicks it to see whether Claude caught the difference.

**A new model is out and you cannot tell whether it helps.** Public scores say little about your own work. Build a repeatable benchmark from tasks you care about, so that you can judge a new model in minutes, and decide beforehand what you will do when one proves better.